The Threads tab belongs to the Inspector, the side panel of the Claude Console's session viewer for Claude Managed Agents (beta). It lists every thread in the session, each with a status, a context size and a cost. Selecting a thread opens its details, which include the agent, the model, the context usage and the cost of that thread.